# Scheduled tasks and custom skills in Claude Cowork

A custom skill in Claude Cowork preserves how you want a task done, and a scheduled task runs work at set times. Decision logging, in which threads become entries in a running log, shows the two features working together.

The skill comes first. After you have given Claude your rules for the task, for instance the entry format and the sign-off rules, a prompt such as "Make what we've done in this task so far into a skill called /decision-log." captures them. Review the skill afterwards, and save it yourself if Claude hasn't.

There are two ways to create the scheduled task: ask Claude to set one up, or open Scheduled in the sidebar. A request in chat can name the timing, the channels to watch, the marker that selects threads, the skill to run and the destination file:

```
Set up a scheduled task for weekdays at 5pm: check #marketing-ops and #leadership for threads with a :decided: reaction since the last run, run /decision-log on each, and append to decision-log.md in Decisions.
```

Each weekday at 5pm, this task looks for threads in the two channels that have a `:decided:` reaction since the previous run, applies `/decision-log` to each, and appends the results to the log.

Folders on your own computer add a requirement. For a scheduled task to use one, the computer has to stay on and awake and the Claude desktop app has to be open, so that Claude can access the folder.